A grant-research tool has Claude read many funder webpages in one long turn. The developer capped the number of page reads per turn, then noticed in the logs that a turn which had been picked up again went past the cap.

The cap is the `max_uses` parameter of Claude Platform's web fetch tool, which limits the number of fetches in a turn. It has a known exception involving Resumable Messages, a beta feature. A turn that is resumed with a resumption token can exceed `max_uses`.

An application that resumes turns this way therefore cannot treat `max_uses` as a hard ceiling for them. If the cap was meant to reduce data exfiltration risk, other controls on the tool are worth considering too: `allowed_domains` restricts fetching to known safe domains, and `url_sources` can stop client-side tool results from counting as a URL source.